Learners in a Spanish-practice app chat with Claude Haiku 5.5, and tricky grammar questions get passed to Claude Sonnet 5.6 in the same conversation. Worried about errors and wasted spend, the developer wrote a filter that deletes the first model's reasoning before each handoff.

That filter can go. When a router, rollback or fallback moves a conversation to another model, keep sending the full history to the Messages API. The API drops any thinking blocks (the parts of a response that hold the model's reasoning) that the target model can't read, and it doesn't bill for them.

In this app, the filter also throws away usable reasoning. Claude Sonnet 5.6 receives reasoning from Claude Haiku 5.5 or earlier, Claude Sonnet 5.5 or earlier, and Claude Opus 5.5 or earlier. Those are the only other models whose reasoning carries over to it.